**Stuck partway through setting up Claude for Teachers for my school. Who do I ask?**

Contact Claude Support. Support is the place for administrators' questions about setting up Claude for Teachers for a US K-12 school or district, and the Help Center article on how to get support explains how to reach the team: https://support.claude.com/en/articles/9015913-how-to-get-support. Support also handles problems with the application itself. Keep in mind that only one application can be open per email domain at a time, so coordinate within your district on who applies. Teachers who can't export their data during account migration should contact Support too, before the deadline at the end of the 30-day window.